A small analytics consultancy has many scripts that call the Anthropic API without stating a geography for inference. Its engineer, Daniel, wants to decide in one place what those requests receive instead of editing each script.

The Anthropic Terraform provider offers `default_inference_geo`, nested under `data_residency` in the `anthropic_workspace` resource. It is the inference geo applied when requests omit the parameter. The available values are "global" and "us", and the default is 'global'.

The value must be a member of `allowed_inference_geos`, the Workspace's list of permitted geos, unless that setting is `"unrestricted"`. This configuration meets the rule:

```terraform
data_residency = {
  allowed_inference_geos = ["unrestricted"]
  default_inference_geo  = "us"
}
```

Should Daniel delete the `default_inference_geo` line afterward, the workspace keeps its current value rather than returning to 'global'.